**Q: What did Anthropic make of how quickly Bain staff took up Claude?**

Steve Corfield, global head of business development and partnerships at Anthropic, commented on it in the August 25, 2026 announcement of the partnership with Bain & Company. He said: "More than 7,000 Bain employees were actively using Claude within weeks of the firm-wide deployment. The speed and breadth of that adoption signal what's possible when the right technology is paired with the expertise to deploy it effectively, and that's exactly what this partnership delivers for Bain's employees and clients."